`@claude review stop` is a Code Review command introduced in Claude Code 2.1.307. It ends an `@claude review always` subscription on a pull request and does not start a new review when it does so. The words `off` and `pause` can be used in place of `stop`:

```
@claude review stop
@claude review off
@claude review pause
```